**Q: Can I work out how many sessions are live on a Claude Code self-hosted runner from its Prometheus counters alone?**

Yes, by subtraction. In a Claude Code self-hosted environment (public beta, Team and Enterprise plans), the runner executes each cloud session in its own child process and tracks it with four lifecycle counters. `sessions_started_total` goes up when the child spawns. When the child exits, exactly one of `sessions_completed_total`, `sessions_failed_total` or `sessions_interrupted_total` goes up, depending on how the session ended. No session lands in two of those three.

Take `sessions_started_total`, subtract the sum of completed, failed and interrupted, and the result is the number of session children running now. For example, 12 started, 7 completed, 1 failed and 2 interrupted means 2 are still running.